A security engineer at a travel booking firm opens her scanner's report each morning and finds a long list of alarms that turn out to be nothing, while her colleagues run a different checker for each language they write in. Anthropic's case study on CodeRabbit, a code review platform that uses Claude, describes both complaints as problems the company addresses. The first is fragmented quality assurance: teams need multiple specialized tools across different languages and frameworks. The second is that security scanning tools overwhelm teams with false positives, meaning alerts about problems that are not real, while missing context-dependent vulnerabilities. CodeRabbit's response is unified quality assurance that combines linting and security tools, and the case study lists Claude's security reasoning with minimal false positives among the reasons CodeRabbit chose it.